The adoption lead at a consulting firm on Claude Enterprise keeps a spreadsheet, filled in from surveys, of who uses Claude in Excel, PowerPoint, Word and Outlook and for what kind of work. She would prefer real records.

Claude for M365 can send its audit trail to an OpenTelemetry collector that the organization operates. With Claude Enterprise (OAuth) sign-in, the trail includes prompts, tool inputs and outputs, and document URLs, plus user identity: `user.email`, `user.account_uuid` and `organization.id`. Activity is therefore tied to a person without extra labeling, whereas a direct-provider deployment carries no Claude user identity unless members sign in through the Enterprise Admin Console.

An organization administrator sets the endpoint in the Claude admin console under Organization settings, Data and privacy, Monitoring, Office Agents. Assistant response text is not included in this setup. The collector holds prompt, document, mailbox and calendar content, so scope access controls and retention accordingly.